An online florist wants to shift its care-instruction writing from live Claude calls to an overnight job. The developer plans to copy the existing request bodies unchanged, including a streaming flag, a fallback setting and a timeout.

The Message Batches API, which processes Messages requests asynchronously, supports nearly all Messages API features, including most beta features. A short list of exceptions has to come out of the copied requests first:

- `stream`
- `speed`
- `fallbacks`
- `server_timeout_minutes`
- `max_tokens: 0`

Async tools aren't available in batch requests either. For the florist, that means deleting `stream`, `fallbacks` and `server_timeout_minutes` from the template and making sure that `max_tokens` is never 0. Features such as prompt caching and server tools, for example web search and code execution, do work in batches.